A junior developer named Tomás has just finished a billing feature and has no idea how to prove that it works. He has Anthropic's Engineering plugin installed and wonders what he needs to type to get help with this.

Ordinary wording is enough, because the plugin's testing-strategy skill, which designs test strategies and test plans, lists its triggers in its description. The phrases are "how should we test", "test strategy for", "write tests for", "test plan" and "what tests do we need". The skill also applies when the user needs help with testing approaches, coverage or test architecture, so the exact phrases are not the only way in. Tomás could write "how should we test the new billing feature?" or "what tests do we need before merging this?", and either message contains one of the listed triggers.